**Q: Why would Optiver bother rewriting a whole trading system from C to C++?**

Almost all of Optiver's software is written in C++, and one large options trading system was the exception. It was written in C, an older language, so it couldn't easily share code with the rest of the firm.

Anthropic's case study on Optiver gives two benefits the firm saw in rewriting it. Teams across Optiver could build on each other's work instead of maintaining separate versions of the same code. Engineers joining the firm would also find one familiar language everywhere. Optiver carried out the migration with the help of Claude Code.